A hotel group's IT team built a plugin for front-desk staff, and its newest version failed the automated check that Claude Enterprise runs on plugin files. The team reviewed the finding and wants to ship that version anyway.

That check is content scanning, an organization setting in claude.ai, and the override lives in claude.ai too. Two kinds of people can allow a version whose scan failed: organization owners, and members whose custom role can manage **Libraries**.

Once the version is allowed, the Plugins API (available to Claude Enterprise organizations only) can report its `content_scan` as `completed` with `warn`, together with the failed scan's `reason`. While it reads that way, the ordinary `warn` rules apply. Members can be served the version, and the team can make it the served version by sending its ID as `served_version_id` to `POST /v1/organizations/plugins/{plugin_id}`.